A plugin connects at turn ten and the application's tool list grows. On Claude API models with preserved thinking, such as Sonnet 5.5 and later, that change to the top-level `tools` invalidates earlier reasoning, and so does re-rendering the `system` prompt. The Claude API has a feature for changes made partway through: tool changes use `tool_addition` / `tool_removal`, and system messages use `role: "system"`, with `clear_at` also part of the feature. Its name is mid-conversation system messages and tool changes.